# Design note: computer use compared with folders in Claude Duet for Mac

Claude Duet for Mac offers two kinds of access to a Mac, both set in Settings > This Mac.

**Computer use** lets Claude see, click, and type in apps that the user allows. It is in beta and off by default, and it also needs Accessibility and Screen Recording allowed in System Settings. On Team and Enterprise plans, an Owner must first turn it on for the organization. Approval is per app, not per step, and Claude can see the whole screen when it has full control.

Claude can do anything the allowed apps can do, including changing or deleting files anywhere on the computer. It takes screenshots as it works, even if the Mac is locked, and saves them with the conversation. What appears on screen can contain instructions meant to mislead Claude, which is called prompt injection. Claude can make mistakes, no safeguards are perfect, and some actions can't be undone.

**Folders** are narrower. Claude can search and read files in added folders, even while the Mac is locked, but adding a folder doesn't let it change the files. It is designed to ask first unless "Always allow" is on. The home folder can be added, except its Library and hidden files; system and source code folders can't. Files that Claude uses are processed on Anthropic's servers, and what it finds stays with the conversation after the folder is removed. On Team and Enterprise plans, the organization's computer use setting covers folders too.

A task that only needs to find and read documents fits folders.